A library e-lending app with staff in Auckland and Vancouver shows a "days left" counter beside each security sign-off. The two offices see different numbers, and one counter has stayed at zero while the code waits for a closing event.

The date comes from `review_date` on an `org_security_control_attestation_updated` activity in the Activity Feed of Claude's Compliance API. It is an ISO 8601 date naming the UTC day on which the attestation, the value recorded for a control on the Security posture page, is due to end. Comparing it with today's UTC date gives both offices one answer:

```python
from datetime import date, datetime, timezone

end = activity.get("review_date")
if end is not None:
    days_left = (date.fromisoformat(end) - datetime.now(timezone.utc).date()).days
```

The Python check for `None` covers attestations that were cleared or saved with no end date. The code should not wait for an activity when the day arrives, because not all end dates get one.